**Where to put the details of a selected shipment**

Olu is porting a freight-tracking tool to Claude. In the original, clicking a shipment pops up a draggable window with its route and history, hovering above the table. He assumes the large view has plenty of room for the same design.

The port is an MCP App, an interactive interface that appears within Claude's conversation, and the large view is full screen mode. One constraint of that mode is no floating panels, so the draggable window has to go.

Three patterns disclose details instead: collapsible sidebars, tabs, and pagination. Olu can show the selected shipment in a collapsible sidebar next to the table, split route and history into tabs, and page through long event lists.